Repeated unfinished turns, calls to your inference provider and MCP servers, and possibly deleted stored files where the Files API is in use: one mistake during a backup test of self-hosted Claude Managed Agents can cause all of these. The mistake is starting a server against the `_restored` database that holds the test copy. No server is needed there, since a load that finishes without error is the whole test.